A tester at an online tutoring company opens the browser console during a lesson call and finds red cross-origin errors. The call works, but she wonders whether to hold the release.

The app is built on the Zoom Video SDK for Web, a JavaScript library for custom video sessions in the browser, and every error points at `log-external-gateway.zoom.us`. The video-sdk/web skill of the partner-built Zoom plugin, in Anthropic's `anthropics/knowledge-work-plugins` repository, says that CORS (cross-origin resource sharing) errors to that host are harmless. It gives the cause as COOP/COEP headers blocking telemetry requests, and says of the errors, "They don't affect SDK functionality."

She should read the hostname in each error first, because the statement covers CORS errors to `log-external-gateway.zoom.us` specifically. For other problems, the skill points to `troubleshooting/common-issues.md`, which holds quick diagnostics and error codes.